**Where do I paste the AWS API key in the Enterprise Admin Console? Setting up Claude Desktop on 3P with Claude Platform on AWS.**

There's nowhere to paste it, because the Enterprise Admin Console doesn't store API keys. A Claude Platform on AWS connection entered in the console uses one of three **Credential kind** values:

- **Interactive sign-in** is AWS sign-in, where each person signs in through your IAM Identity Center.
- **Cloud vendor profile** uses a named AWS profile on each device.
- **Helper script** uses a script on each device that prints the key.

If you want key-based access, the helper script is the console method that supplies a key. Select the kind under **Organization settings > Desktop 3P > Connection** on claude.ai and fill in that method's connection fields.